A freelance developer set `CLAUDE_CODE_ATTRIBUTION_HEADER=0` to stop Claude Code from prepending its attribution block, the short system prompt text with the client name, version and conversation fingerprint. She still finds the block on a few requests and suspects the setting is broken.

The remaining requests may be auto mode classifier requests, which are a defined exception. Claude Code keeps the block on them, even with the variable at `0`, when two conditions are both true:

* The requests go to `api.anthropic.com`, meaning `ANTHROPIC_BASE_URL` is unset or names that host and no third-party provider is selected.
* The credential in use isn't an Anthropic profile or federation credential.

She connects directly with no base URL set, so the first condition holds. If her credential is also neither of those two kinds, the block on classifier requests is expected behavior.